An AI pilot needs someone to own outcomes and coordinate across functions, which is the job of the pilot lead. Implementation and troubleshooting fall to technical resources, while domain expertise and testing in real-world scenarios come from business users. Clearing organizational barriers and keeping stakeholders aligned belong to executive sponsors. These four roles make up the team structure recommended in Anthropic's Enterprise AI Transformation Guide.